**Getting auto-open back after an admin changes the default**

Users who want Claude to reopen with their Excel, PowerPoint, or Word files can restore that behavior even when their admin has set the `auto_open.default_on` slug in `disabled_features`. For a single file, the option is **In this file**. For their own files in general, it is **In files where you've opened Claude**, and the slug does not override a selection someone previously made with that option on their device. Both options appear in the Claude add-in's settings under **Auto-open Claude**.